A bookkeeper at a small trading firm is handed one long string of letters and digits and asked what the company's wallet did that afternoon. She can see that tokens moved, but not who sent what to whom.

The `tres-tx-story` skill, titled TRES Transaction Story, handles this case. It is part of the TRES Finance plugin for Claude Code and analyzes a blockchain transaction by its hash, the identifier string she was given. The skill works in a set order. It fetches the transaction from TRES Finance, renders a flow diagram showing all asset movements, and then explains in plain English what happened. To use it, she gives Claude the hash and asks it to explain or visualize the transaction, which are two of the requests that the skill is meant to trigger on.